Three home-grown file generators sit inside an HR onboarding product: one assembles welcome decks, one fills in role handbooks, and one tallies training hours in a workbook. Each breaks whenever a layout changes, and the two-person team is tired of patching them.

Anthropic's pre-built Agent Skills in the Claude API cover all three Office formats. A Skill adds specialized expertise to Claude, and each has a short identifier:

- `pptx` is the PowerPoint Skill, which creates and edits presentations. It suits the welcome decks.
- `docx` is the Word Skill, which creates and edits documents. It suits the handbooks.
- `xlsx` is the Excel Skill, which creates and analyzes spreadsheets. It suits the training-hours workbook.

A Messages API request names a Skill in its `container` parameter, and Skills require the code execution tool to be enabled in `tools`. The Python `container` value for the decks is:

```python
container={
    "skills": [{"type": "anthropic", "skill_id": "pptx", "version": "latest"}]
}
```